**We have a custom tool that kicks off a full test suite, and it's slow. Is there any way around waiting for it before replying to Claude?**

The Claude API offers async tools, an optional way to handle a slow user-defined tool (one whose schema you write and whose code you run). Your application answers the call with a `tool_result` block before the test suite finishes, then sends the suite's output later.

Adopting them affects your loop code. The canonical `while` loop keyed on `stop_reason` runs each tool, returns its output as a `tool_result` block, and repeats while `stop_reason == "tool_use"`. An application that uses async tools has to change that loop.